Last spring a literacy nonprofit spent two weeks on an application before noticing that it didn't qualify. Its grant writer wants to catch that kind of problem on the first day.

The `/funder-and-grant-research` skill in Claude for Nonprofits, used in Claude Cowork, can check an organization's fit before anyone puts time into applying. The grant writer shares the funder's request for proposals along with documents that describe the organization. Claude then rates each requirement with one of three labels: "Met", "Not met", or "Can't tell yet".

A "Can't tell yet" rating needs a follow-up. For each requirement with that label, the grant writer shares whatever was missing and asks Claude to check again.